A fitness-equipment maker's release tool fetches its manual-writing agent's entire delegation config, edits one field and writes everything back, out of fear that a partial write would erase the rest.

With Claude Managed Agents (beta), a partial write is enough. When an agent already has a `multiagent_20261001` block, an `agents.update()` that sends the same type is merged into the stored block level by level, and any omitted key keeps its stored value. Every object sent needs its `type`. This update touches only `workflows` and leaves the block's other members as stored:

```json
{"multiagent": {"type": "multiagent_20261001", "workflows": {"type": "disabled"}}}
```

The merge has exceptions. `null` resets a key, and every key inside it, to the default. A `predefined_agents` list replaces the stored list, a member sent with a different `type` is replaced whole, and changing the block's own type replaces the whole block.